**Worked example: two companies, one agent**

Suppose a bookkeeper keeps the books for a parent company and a subsidiary, each with its own QuickBooks Online company, and uses Meridian Connector for QuickBooks, a plugin on the Claude marketplace, to work on them from Claude.

The first step is connecting both companies. Meridian Connector for QuickBooks allows multiple QuickBooks Online companies on the same agent, and its listing recommends this for booking intercompany journal entries, which record activity between related companies. The bookkeeper picks read-only or read-write access separately for each company. Because entries will be booked in both, both get read-write access here. A third company connected only for reference could be left read-only.

Next comes the entry itself. The connector's tool for journal entries is `create_journal_entry`. Other transaction types have their own tools: `create_bill` and `create_bill_payment`, `create_expense` and `create_vendor_credit`, and `create_invoice`, `create_sales_receipt` and `create_deposit`. The connector also has `delete_transaction`.

The bookkeeper then wants the supporting paperwork stored with the entry. Meridian Connector for QuickBooks can upload receipts and supporting files and attach them to QuickBooks transactions. Its tools for attachments and uploads are `create_attachment_upload`, `create_payload_upload`, `get_attachment` and `delete_attachment`.

Reporting is the last step. If the bookkeeper's firm has its own reporting template, the listing says that the connector can fill in that firm-specific template automatically.